**"Show full prompt" vs. "Open in": what's the difference?**

*Both appear while I'm looking at a flagged agent in self-hosted Claude Managed Agents, and I don't want to trigger something by accident.*

One is for reading and the other is for sending. Both belong to **Fix with Claude Code**, the option in risk detection for handing a fix to Claude Code. Clicking **Show full prompt** displays the prompt so that you can read it. **Open in** is the control that sends the prompt to Claude Code. A careful order is to read first and send second. If you'd prefer not to involve Claude Code after seeing the prompt, **Open agent** lets you change the agent yourself.